When cost per task falls but the pass rate slips too, a developer needs to know which edit did it. That question has an answer only if the edits were kept apart. A Claude API project that both downscales its images and shortens its visible responses therefore receives two separate diffs, each attributable on its own. The `/claude-api cost-optimize` workflow applies this to every change it delivers: one diff per lever.